# Troubleshooting: "Ask your admin to check Claude's installation" in Claude Desktop

**Symptom.** A user starts an SSH remote session on a Linux host and sees the card "Ask your admin to check Claude's installation". The device has `sshHostProgramsPreinstalled` set to `true`, so Claude Desktop runs the remote server and Claude Code from `/usr/libexec/claude-desktop-ssh` instead of uploading them.

**Cause.** Users can get this card when that folder fails one of its conditions. Claude Desktop doesn't detect every fault, so go through the whole list yourself, including on hosts where no card appears.

**Names.** The remote server belongs in a folder named for its version, and the Claude Code file is itself named for its version:

```text
/usr/libexec/claude-desktop-ssh/srv/<SSH helper version>/server
/usr/libexec/claude-desktop-ssh/ccd-cli/<Claude Code version>
```

**Owner and mode.** Root has to own both files and every parent folder, and none of them may be writable by a group or another account. SSH users still need to enter the folders and to read and run both files.

**Kind of file.** Both programs have to be regular files without a setuid bit, a setgid bit or file capabilities. A symbolic link isn't allowed, whether it is the folder itself or something inside it.

**File system.** A network share doesn't qualify. The folder has to be on the machine's own disk or in the container's image. If SSH logins start in a container, the files go into that container's image.

**Tools that SSH users can run.** Every host has to let SSH users run `/bin/sh`, and both `stat` and `readlink` from `/usr/bin` or `/bin`. The `stat` there must support the `-c` option, as the one in GNU coreutils does.